**Does `eager_input_streaming` cost me anything?**

*I assumed it was a free latency win on the Claude API: the same tool arguments, just sooner. Right?*

You do give something up, namely server-side checking. By default the Claude API buffers and validates each tool-input parameter before sending it. With `eager_input_streaming: true` on a tool, that buffering is off, so the API neither validates nor coerces the parameter.

The `partial_json` fragments you accumulate from `input_json_delta` events can then be bad in two ways. They may be cut off partway through a parameter when the response reaches `max_tokens`, or they may be invalid JSON that the model emitted. Your client has to handle both.

One exception applies on Claude Opus 5.6 and Claude Sonnet 5.6: a tool that also sets `strict: true` is still checked, and its input can arrive all at once at the end.